**`vim` doesn't work in the shell session. How is Claude supposed to change a file and then try it out?**

Offer two tools in your Claude API requests: the text editor tool and the bash tool. The text editor tool views and modifies text files, so the edit goes through it. Claude then requests the command that runs the file through the bash tool, for example `pytest && coverage report` after a code change.

Interactive editors such as `vim` are unavailable in a bash tool session because it cannot run commands that wait for input on stdin. The bash tool is a client tool: your application executes the requested command and returns the output in a `tool_result` block, which is how Claude sees the effect of its edit.